**getMediaStream() in the Zoom Video SDK for Web**

`getMediaStream()` is the Zoom Video SDK for Web method that gives an app the stream object for a session. It works only after `join()` completes. The Zoom plugin's video-sdk/web skill, based on SDK v2.3.x, explains that the stream object is not available until the session has been joined. A call made before that point returns undefined. The skill lists this ordering rule first among its key learnings for the SDK.